# The Snowflake SQL API v2 in Anthropic's Snowflake plugin

Anthropic's claude-tag-plugins repository on GitHub holds plugins that connect @claude to SaaS services, with one plugin per service. The Snowflake plugin contains a skill named snowflake-api, and the skill's file `references/api.md` is an endpoint reference for the Snowflake SQL API v2. It gives the base URL as `https://${SNOWFLAKE_ACCOUNT}.snowflakecomputing.com`.

The API that the reference describes is small. It has exactly three endpoints:

- `POST /api/v2/statements` submits a statement.
- `GET /api/v2/statements/{handle}` polls a statement's status or fetches its results.
- `POST /api/v2/statements/{handle}/cancel` cancels a statement.

There are no separate endpoints for browsing the catalog, managing warehouses or managing users. Those jobs are written as SQL, using `SHOW`, `DESCRIBE`, `INFORMATION_SCHEMA` and `ACCOUNT_USAGE` queries, and are sent through `POST /api/v2/statements` like any other statement.

All three endpoints share the same required headers:

```
Authorization: Bearer ${SNOWFLAKE_TOKEN}
Content-Type: application/json
Accept: application/json
User-Agent: <name>/<version>
```

The `User-Agent` line is mandatory, and the reference warns that a request lacking one is rejected. A fifth header, `X-Snowflake-Authorization-Token-Type`, declares what kind of bearer token is being presented. Its possible values are `KEYPAIR_JWT`, `OAUTH` and `PROGRAMMATIC_ACCESS_TOKEN`. This header is optional, because Snowflake works out the type from the token itself when the header is left off.